**Closing the laptop in the middle of a Cowork task**

A graduate student gives Claude Cowork a long job late in the afternoon at the university library. The building closes in ten minutes, and he has to shut his laptop and cycle home. Will the job stop when the lid goes down?

Under the change Anthropic announced on July 7, 2026, it will not. Claude Cowork sessions run remotely, in beta. A remote session is one that does not run on the user's own machine, so it does not need that machine to stay open. Anthropic's changelog puts it this way: "Close your laptop and the work carries on."

The student can start the session, close the laptop and leave. Two conditions apply: remote sessions are a beta feature, and Anthropic said the rollout would take several weeks, beginning with the Max plan.